**Are agents in a multiagent session isolated from each other?**

*Claude Managed Agents, one session, several agents. Does each get its own files and secrets?*

They do not. In Claude Managed Agents (beta), all agents in one multiagent session share the sandbox, the files in it and the vault credentials. Assigning one agent to read the web and another to write separates two things only: their tools and their conversations.

When you need a firmer boundary, run two sessions, each with its own environment and its own vault. Put your application between them and let it pass only fixed fields, such as an order ID, from one session to the other.